A university lab gives students a data-analysis helper built on the Claude API. The grant allows $400 a month, but the lab's Build tier permits spending up to $1,000, and a teaching assistant currently checks the total every Friday.

A custom spend limit takes over that chore. An organization can set its own monthly limit below its tier's cap:

1. Go to Spend limits in the Claude Console (`platform.claude.com/spending/spend-limits`).
2. Next to the organization's **Monthly spend limit**, click **Adjust limit** or **Set limit**.
3. Enter the new value, here $400.

The value cannot exceed the current tier's cap, so this control lowers the ceiling but never lifts it. Once usage reaches the chosen amount, Claude API requests return HTTP 400 with error type `invalid_request_error` until the time stated in the message, or until the limit is raised or removed.